**A conversation: "Do we need spiffe-helper to call the Claude API?"**

*Two engineers are planning Workload Identity Federation for Python, Go and Java services under SPIRE. Each service presents a JWT-SVID, its signed SPIFFE identity token.*

**Mira:** I would like to avoid running spiffe-helper, the sidecar that keeps the JWT-SVID in a file.

**Jonas:** The Anthropic SDKs also accept a token provider, which fetches the JWT-SVID from the SPIFFE Workload API. It requires a Workload API client library in the application's language. py-spiffe for Python and go-spiffe for Go are both mature.

**Mira:** What does the Python version look like?

```python
import os
import anthropic
from anthropic import WorkloadIdentityCredentials
from spiffe import JwtSource

AUDIENCE = "https://api.anthropic.com"
jwt_source = JwtSource()


def fetch_jwt_svid() -> str:
    return jwt_source.fetch_svid(audience={AUDIENCE}).token


client = anthropic.Anthropic(
    credentials=WorkloadIdentityCredentials(
        identity_token_provider=fetch_jwt_svid,
        federation_rule_id=os.environ["ANTHROPIC_FEDERATION_RULE_ID"],
        organization_id=os.environ["ANTHROPIC_ORGANIZATION_ID"],
        service_account_id=os.environ["ANTHROPIC_SERVICE_ACCOUNT_ID"],
        workspace_id=os.environ.get("ANTHROPIC_WORKSPACE_ID"),
    ),
)
```

**Jonas:** `JwtSource()` connects to the SPIRE Agent socket at `SPIFFE_ENDPOINT_SOCKET`, and `audience` is a set of strings. The SDK invokes `fetch_jwt_svid` ahead of every token exchange, so the SVID it presents has not expired.

**Mira:** Then Java can do the same.

**Jonas:** Java is the one exception. The Anthropic Java SDK does not accept a token provider, so that service reads the file that spiffe-helper maintains. The file approach works in every SDK language and takes the least code.

**Mira:** Our federation rule has `token_lifetime_seconds` set to 600. Does that govern the SVID?

**Jonas:** No. Two tokens are involved. The workload presents the JWT-SVID and the exchange returns an Anthropic access token. The 600 seconds belong to the access token, which the SDK refreshes automatically before it expires.